# Questions and answers: Yasser Elsaid and Chatbase

**Who is Yasser Elsaid?**
He is the founder of Chatbase, a customer support platform that uses Claude and is the subject of an Anthropic Claude Platform case study.

**What led him to start the company?**
Elsaid saw potential for customer support in emerging AI technologies such as vector databases. Demos of AI engaging in meaningful conversations with data, which he studied, showed him what the technology could do for customer service.

**How did Claude's strengths come to light at Chatbase?**
The company built a tool with which customers could test different AI models side by side. According to the case study, which does not state a Claude version, this comparison revealed Claude's superior conversational abilities.

**How did Elsaid describe the difference between models?**
He said: "Claude is more conversational and provides more details - it asks questions at the end, trying to see if the problem was solved. Other models are less warm, just straight to the point, not really conversing with the person."

**What did the Chatbase team learn from using its own product?**
Acting as its own first customer, the team discovered two uses for AI. One was handling routine inquiries, and the other was surfacing insights about customer sentiment and product feedback.

**What kinds of insight did Elsaid name?**
He listed three things the AI can summarize: exactly what customers want, which parts of the product they dislike, and how their sentiment changes over time.